**Q: I thought `client.beta.files` always sent the dated Files beta header for me. After upgrading the Anthropic Python SDK the responses look different. What happened?**

That behavior ended in version 1.2.0 (2026-08-27). The beta Files and Skills namespaces, `client.beta.files` and `client.beta.skills`, stopped sending the `files-api-2025-04-14` and `skills-2025-10-02` headers. They began returning the same generally available (GA) shapes as `client.files` and `client.skills`, with `Beta`-prefixed type names under `anthropic.types.beta`.

Raw HTTP was the exception. Requests that still sent those headers on raw HTTP kept receiving the beta shapes, so a hand-written request with the header and an SDK call without it could return different structures.